**Code review: a hand-built buffer for streamed Claude replies**

*Question:* My reviewer flagged the `$buffer .= $event->delta->text` line in my PHP streaming handler. I believed concatenating deltas was the only route to a full Claude reply when streaming. Is there something better?

*Answer:* Your reviewer has a point. The Anthropic PHP SDK includes `Anthropic\Lib\Streaming\MessageAccumulator`, a helper that consumes stream events and assembles the complete final message. That message holds more than text: it has the parsed tool input, the stop reason and the usage. Drop the manual joining and feed the events to the accumulator:

```php
use Anthropic\Lib\Streaming\MessageAccumulator;

$accumulator = MessageAccumulator::forMessages();
foreach ($stream as $event) {
    $accumulator->accumulate($event);
}
if (!$accumulator->isComplete()) {
    throw new RuntimeException('The stream ended early');
}
$message = $accumulator->message();
```

Tool input that isn't valid JSON comes back empty, so validate it before running a tool.